The events manager at a catering company states her policy in one sentence: a message goes to her when it changes an order for an event that is already confirmed. The developer's word-frequency model cannot learn it. "Add ten guests" appears both in early quote requests and in last-minute changes, so the vocabulary is identical.

This class is defined by a condition, not by a pile of examples, which makes Claude on the Claude API the better fit for the routing. Claude excels at applying underlying rules when classes are defined by conditions. Traditional machine learning often relies on bag-of-words models, which look at which words occur, or on simple pattern matching. The developer writes the manager's sentence into the classification prompt as the definition of her category, and Claude judges each ticket by its meaning against that rule.